**I'm writing a Go service that adds credentials to a Claude Tag Bundle. What must the request contain, and do I list each endpoint that Claude may call?**

Send three things to the Claude Tag API (beta, Claude Enterprise organizations only): a name (`display_name`), the service's hosts (`allowed_hosts`) and an `auth` object that holds the secret. The Go SDK spells that object `Auth`, as does the C# SDK.

Listing endpoints is optional. A credential covers every path on its hosts unless you send path prefixes, so send them when Claude should use the credential on only part of the service. Plan for the HTTP methods too: Claude can use the credential with every method, so it isn't limited to reads.